One year from the primary completion date is the window for posting a trial's results, where 42 CFR Part 11 applies. Four kinds of information are posted: how participants flowed through the study, their baseline characteristics, the primary and secondary outcome measures, and adverse events. According to Anthropic's clinical-trial-protocol skill in the anthropics/healthcare repository, whose protocols are preliminary, the destination for these results is ClinicalTrials.gov.